Task 4 (Chart Generation) of Anthropic's initiating-coverage skill, in the financial-services repository, sorts its 25 required charts into six groups. Investment Summary has chart 01. Financial Performance has 02, 03, 04, 10, 11, 12 and 14. Company 101 has 05-09, 15 and 16. Competitive/Market has 17 and 18, Scenario Analysis has 13, and Valuation has 28-34. Ten further charts, numbered 19-27 and 35, are optional and cover topics such as customer acquisition, unit economics and product roadmap. Adding them raises the total to 26-35.